**`PreToolUse` on the `Skill` tool in Claude Code**

A `PreToolUse` hook in Claude Code runs on tool calls inside the agentic loop. When it matches the `Skill` tool, it fires only if Claude itself calls that tool. A user who types `/skillname` directly bypasses `PreToolUse`. The `UserPromptExpansion` event, which runs when a user-typed command expands into a prompt, fires on that direct path and covers the gap.